The term "sign-in connection" belongs to signing in with Claude, a beta feature of Claude Platform. It names the record of a lasting link between an OAuth app and one user's Claude account. Once the user has signed in, the connection allows the app to obtain new ID tokens with no further sign-in. Both sides can end it: the app's developer or the user does so by unlinking the app.